A kept checkpoint is what defends a customer against a rewritten history in the Access Transparency transparency log, a beta feature of Anthropic's Compliance API. A checkpoint is the signed statement of the log's origin, size, and root hash. Its signature by a key listed in Anthropic's published key fingerprints proves that it came from Anthropic's log. A consistency proof from the checkpoint saved last time proves that the history already observed only grew.